File checks, a beta part of Inference hooks for Claude Enterprise, write Activity Feed records for files that the AI security server denied and for files that proceeded because no verdict could be obtained. A record states that it concerned a file and contains no further file data. Three cases add nothing to the feed: a file refused for its size, a file refused with no verdict, and a file that proceeds because Anthropic can't read whether the organization may use Inference hooks.